`precondition` is an optional field on the `update` operation for memories (text documents in a memory store) in Claude Managed Agents (beta). No other memory operation accepts it. Its shape is:

```
{"type": "content_sha256", "content_sha256": ...}
```

When the supplied hash doesn't match, the update returns `409` with `memory_precondition_failed_error`.